# Reading a bucket inventory before an EFS storage delete

An engineer on Claude Platform is preparing to delete the storage destination (Anthropic's record of a bucket) for an Amazon S3 bucket that served as customer-owned storage for Enterprise Frontier Safeguards (EFS, in beta). `slab/` and `media/` should be empty first, so the engineer takes three inventories.

**Inventory 1: the retention period for the last data sent hasn't ended.** Both prefixes are full. The correct action is none. Most of this content leaves by itself a few days after that period ends. Deleting earlier loses data, and Anthropic gives no warning when that happens.

**Inventory 2: a few days after the period has ended.**

| Location | Found | Action |
| --- | --- | --- |
| `slab/` | Several current objects | Delete them without a version ID |
| `media/` | Old versions and delete markers only | Wait for the lifecycle rules |
| `safeguards-data/slab/` | One current object | Delete it without a version ID |
| `safeguards-data/media/` | Nothing | None |

The last two rows matter because the emptiness condition covers both levels. In a bucket that uses `safeguards-data/`, the prefixes beneath it follow the same removal and version-protection rules as their counterparts at the top.

The second row isn't empty yet, because old versions and delete markers count as contents. The new deletes in rows one and three create more of them. The engineer allows at least 3 days after each delete for the lifecycle rules to clear them.

**Inventory 3: all four locations are empty.** The delete can go ahead. Anthropic's access stays in place until it finishes, because Anthropic looks in the bucket first.